# Decision guide: which C++/CLI tool for which garbage-collector problem

A C++/CLI wrapper joins native code to objects that the .NET garbage collector can move or collect. The UI Integration Guide for Zoom Video SDK Windows, in the Zoom plugin of anthropics/knowledge-work-plugins, uses a different tool for each situation.

**A native class must keep a reference to a managed object for callbacks.** Use `gcroot<T^>` from `<vcclr.h>`. According to the guide, it prevents the collector from moving or collecting that object while native code holds the reference, and without it callbacks will crash. The guide flags this as critical.

```cpp
gcroot<MyLibraryWrapper::ManagedWrapper^> m_managed;
```

**Native code needs a pointer into a managed byte array.** Use `pin_ptr`, which stops the collector from moving the array and unpins it automatically at the end of its scope. Return early for a null or empty array, and pass `data->Length` alongside the pointer.

```cpp
void SendData(array<Byte>^ data) {
    if (data == nullptr || data->Length == 0) return;
    pin_ptr<Byte> pinned = &data[0];
    unsigned char* nativePtr = pinned;
    m_pNative->sendData(nativePtr, data->Length);
}
```

**Native resources must be released even if C# never disposes the wrapper.** Give the `ref class` a finalizer, `!ClassName()`, which the collector calls when Dispose wasn't called. Pair it with a destructor, `~ClassName()`, which `Dispose()` or a `using` statement calls. The guide relies on the two together to guarantee cleanup.

**C# code is finished with the wrapper.** A `using` statement calls `Dispose()` automatically and is the guide's preferred form. The alternative is an explicit call in `finally`, which runs the C++/CLI destructor:

```csharp
var wrapper = new ManagedWrapper();
try {
    wrapper.Initialize();
} finally {
    wrapper.Dispose();
}
```